Priya has just bought a terraced house in Leeds and is using Claude to plan the small jobs it needs. She would rather not jump between browser tabs to work out who can do them. The Checkatrade plugin is meant for this. It is listed in the Claude marketplace at claude.com/marketplace/plugins/checkatrade, and it lets users find local tradespeople in the UK and book fixed-price jobs without leaving Claude.

Priya opens the listing and selects "Add to Claude". After that she can give Claude a UK postcode and a plain-English description of a job, and the search for a tradesperson happens in Claude. For common, straightforward jobs, such as a boiler service, Claude can also surface fixed-price options and guide her through the booking.